**Q: I run a small bakery and want to get better at looking things up with AI. Does Claude Academy teach that anywhere?**

Yes. The Claude Academy course AI Fluency for Small Businesses includes a lesson on researching with AI, and it has two goals. The first is using Description, the skill of communicating what you want, to write prompts that direct AI to gather and synthesize information relevant to your business. The second is using Discernment, the skill of judging what comes back, to evaluate AI-generated research for accuracy, relevance and appropriateness before you act on it. For a bakery, that covers both halves of the job: asking a useful question about something like licensing requirements, and then deciding whether the answer is sound enough to use.